Two server connections mean two client objects under the Model Context Protocol (MCP). A connection to the Sentry MCP server is maintained by one MCP client object, and a subsequent connection to the local filesystem server gets an additional object of its own instead of reusing the first. The runtime that instantiates both objects in this example belongs to Visual Studio Code, which plays the part of the MCP host, the application that coordinates the clients.